Before adding any tool to his setup, Tomasz, a freelance Flutter developer, likes to know what each piece is and where it will execute. He is looking at a Claude plugin for his language and wonders whether its server component is hosted somewhere else or sits on his own laptop.

The Dart and Flutter plugin for Claude, the official plugin for those two technologies, answers this in its "What's included" list on the Claude plugin marketplace. It includes the Dart MCP Server, and that entry is marked "Runs on your computer". For Tomasz, this means the server runs on his own machine. The plugin installs the Dart MCP Server together with a set of Flutter/Dart Skills, such as dart-add-unit-test and dart-fix-runtime-errors, which appear as separate entries in the same list.